**zoom_events_tickets:read and zoom_events_tickets:read:admin**

These two classic Zoom OAuth scopes belong to Zoom Events and differ in description but not in their API lists. `zoom_events_tickets:read` is described as "View event tickets and event ticket details", while `zoom_events_tickets:read:admin` is described as "View event tickets information". The Zoom plugin's scopes reference in anthropics/knowledge-work-plugins lists the same two APIs under each: Get a ticket and List tickets.